An events agency's developer, Lucía, has her remote Model Context Protocol (MCP) server ask planners for venue details. She grouped street, city and postcode into one nested `address` object, and now the tool call sometimes fails in Claude chats.

She is using a form request in MCP elicitation (specification version 2026-07-28), where Claude builds a form from a schema that the server sends. Claude can refuse a form with a type or string format that the MCP specification doesn't allow, nested objects included, and the tool call can then fail. Lucía should replace the nested object with separate fields of allowed types.

In a chat conversation, Claude checks `required`, lengths, ranges, item counts, choices, and string formats before it sends an answer. Her server should still validate every answer itself.